**Decide what to keep and what to delete** opens the credential deletion for a compromised MCP tunnel in Claude Enterprise. If your security team needs evidence, one copy of the stored credentials goes into encrypted offline storage before anything is deleted, and that copy is kept. Your own certificate authority (CA), if you deployed one, is included in the deletion, as is each other backup. Delete backups when no install uses the CA.